`--profile` and `ant auth logout` each expose a gap in routing by profile when the `ant` CLI is used with a self-hosted Claude Managed Agents server. The flag has no effect on `ant beta:worker` commands, which ignore it. The logout command affects the other `ant` commands: once it has run, they no longer use the active profile. In both cases a terminal that lacks `ANTHROPIC_BASE_URL` can send the request, with its secrets, to `api.anthropic.com`. Setting the variable to the server's URL closes both gaps:

```bash
export ANTHROPIC_BASE_URL=https://cma.example.com
```